An IT coordinator at a publishing house, Tomás, wants an inventory of the Claude Tag setups his organization has created, with the most recent ones at the top so he can see what colleagues added last week.

These setups are Bundles, each with a name, description and instructions, and Anthropic's beta organization API lists them through List Bundles:

```
GET /v1/organizations/claude_tag/bundles
```

No sorting is needed on his side, because the organization's Bundles come back newest first by `created_at`. The response has one gap that affects an inventory: a Bundle that Claude Tag manages for itself is not listed. Tomás labels his spreadsheet accordingly, as the organization's Bundles without any that Claude Tag keeps for its own use.